Lina Ochman of Anthropic observed in her September 10, 2026 Claude SMB Tour article that the owners furthest along in AI adoption deliberately keep a person in the driver's seat. At KBSO Consulting, a women-led, 40-person engineering firm in Indianapolis, new hires review every Claude-generated summary as on-the-job training. A husband-and-wife branding agency in New Jersey automated its proposal-to-contract flow but kept a human "send" on every prospecting email. HireEffect, a 20-person Dallas back-office firm handling clients' payroll data, built PII (personally identifiable information) redaction and a registry of every Claude workflow before rolling it out to staff.